**I started self-hosted Claude Managed Agents with Docker Compose moments ago and the health check says "degraded". Did I break something?**

Probably not. Right after start, the server can report `"status":"degraded"` for a few seconds while its first checks run. Wait briefly and query the readiness endpoint again from the Docker host:

```bash
curl -s http://127.0.0.1:8400/cma-server/readyz
```

A server that is ready answers with `"status":"ready"`, and you can go on to create an agent and start a session. Two outcomes mean it's time to troubleshoot: the status stays at `degraded` instead of clearing, or the server answers `"status":"not_ready"`.